**Meeting minutes: school software team, Claude tooling choices**

*Attending: platform, mobile, and curriculum engineering.*

**1. Workspaces and agents.** Platform reported that these are set up by hand. Agreed to adopt the `anthropics/anthropic` Terraform provider, Anthropic's official tool for managing Claude Platform resources, workspaces and agents among them, declaratively as code.

**2. Batch of shell scripts.** Curriculum runs scripts that send lesson text to the Claude API. Agreed to standardize on `ant`, Anthropic's command-line tool for shell scripting and interactive use, which offers typed flags and response transforms. The latest version is `2.24.0`, available from the releases of `github.com/anthropics/anthropic-cli`.

**3. iPad reading app.** Mobile already codes against Apple's `LanguageModelSession` API and proposed the Apple Foundation Models library, Anthropic's Swift package for using Claude through that API. Approved, with a note that it is an integration exposing Claude through Apple's framework surface and should not be treated as a general-purpose Messages API client.

**4. Tutoring agent.** Someone asked whether `ant` or the Swift package could run a multi-step tutor. Platform explained that the CLI, the client SDKs, and the libraries all leave the developer sending each request and handling each response. The agent loop, tool execution, and runtime come from three higher-level products:

- Claude Code, an agentic coding tool to which coding tasks are delegated.
- Claude Agent SDK, for building agents that run in a process the team operates.
- Claude Managed Agents, for running agents in Anthropic's managed infrastructure.

Nobody wanted to operate another process, so the tutor prototype goes to Claude Managed Agents.

**Actions.** Platform drafts the Terraform configuration. Curriculum ports one script to `ant`. Curriculum engineers try Claude Code on the porting task.